**Fourteen tools for Claude, grouped by name**

Fourteen tools make up this Claude marketplace integration. Three names refer to services: `get_services`, `search_services` and `connect_service`. Triggers, actions and queries appear in five: `get_triggers`, `get_actions`, `get_queries`, `run_action` and `run_query`. Applets appear in four: `search_applets`, `get_applet`, `create_applet` and `enable_applet`. The last two are `get_user_info` and `geocode`. Together they form the tool list of the IFTTT integration for Claude.